**Q: Checking before I write the client: Zoom Scheduler schedules get list, create, read, update and delete, and the update is a PATCH. Correct?**

Correct. The Scheduler reference in the partner-built Zoom plugin for Claude lists five operations under the schedules tag of the Zoom Scheduler API:

```
GET    /scheduler/schedules                list_schedules
POST   /scheduler/schedules                insert_schedule
GET    /scheduler/schedules/{scheduleId}   get_schedule
PATCH  /scheduler/schedules/{scheduleId}   patch_schedule
DELETE /scheduler/schedules/{scheduleId}   delete_schedules
```

The right-hand column holds the operation IDs, and they mix singular and plural forms. `insert_schedule`, `get_schedule` and `patch_schedule` are singular, while `list_schedules` and `delete_schedules` are plural, even though the delete path takes a single `scheduleId`. Copy them exactly if your client refers to operations by ID.